`$.command.register`, `$.tool.register`, `$.ui.toast`, `$.ui.log`, `$.ui.status`, `$.ui.close`, and `$.store.set` all share one stub in a Claude Code mod test: `() => ({ value: undefined })`. A stub is a hook that answers in Claude Code's place, registered with `on` under the call's name minus the `$.` prefix. Stubs for `ui.toast` and `ui.log` can read the message from `e.text`.

```typescript
on('store.set', () => ({ value: undefined }))
on('ui.status', () => ({ value: undefined }))
```